**Q: I'm in-house. My understanding is that I can ignore matter workspaces when using vendor-agreement-review unless they've been turned on. Is that so?**

Yes. The skill, in the commercial-legal plugin of anthropics/claude-for-legal, has Claude check `## Matter workspaces` in the practice-level CLAUDE.md. When `Enabled` is `✗`, the default for in-house users, practice-level context is used and the matter machinery stays invisible. If workspaces are enabled and no matter is active, Claude is to ask: "Which matter is this for? Run `/commercial-legal:matter-workspace switch <slug>` or say `practice-level`." You then either switch to a specific matter or continue at the practice level.